A code review ahead of a Claude Sonnet 5.6 rollout can ask three questions of every Messages API response handler. Does it pick blocks by `type`, or does it reach for `content[0].text`, which fails if the first block isn't text? In a tool-use loop, does it return all the model's thinking exactly as received, empty blocks included? Does it inspect why the response stopped? All three matter for one reason: any response from this model may open with `thinking` blocks. Selecting by type in Python is short:

```python
for block in response.content:
    if block.type == "text":
        print(block.text)
```